Losing contact with the key management service that holds a customer-managed key (CMEK) doesn't alter anything that Claude Platform has already stored. The CMEK is the key you hold so that Anthropic can encrypt your data with it. New records are the exception to watch: any record that Anthropic can't encrypt during the outage isn't kept. Once the key stops working, protected data also can't be decrypted by Anthropic until the service is reachable again.